Nadia, a startup's first engineer, has deployed her Worker and has its address. She now needs Anthropic's side to notify it whenever a session starts running.

For the Cloudflare Worker demo in anthropics/claude-quickstarts, the next step is registering a webhook. Nadia opens the Console, goes to Manage → Webhooks, and registers the Worker's URL for the event `session.status_run_started`. The webhook must be in the same workspace as the self-hosted environment. The Console then issues a secret of the form `whsec_...`. During deployment she set `ANTHROPIC_WEBHOOK_SECRET` to a placeholder, so she now sets it for real by running the same command again and supplying the issued value:

```sh
npx wrangler secret put ANTHROPIC_WEBHOOK_SECRET
```

The Worker in `src/index.ts` checks each delivery's signature before it polls the work queue.